**What must still match in a long, compacted agent run**

Late in a Claude Sonnet 5.5 agent session, the earliest messages may no longer take part in the prefix check, the test of whether content before a resent thinking block has changed. The system prompt and tool definitions remain in scope, as do messages from a certain point forward. If the agent uses async tools, any call unfinished at that point stays in scope together with its last result before it. The point in question is the threshold compaction block, produced by compaction at a token threshold.